The developer of a board game café's reservation assistant assumed that the conversion step would tidy up awkward tool definitions for her. One of them is called `book table!`, and it comes out exactly as it went in.

The Anthropic SDK's client-side MCP helpers turn an MCP (Model Context Protocol) server's tools into runnable tools for a self-hosted sandbox worker in Claude Managed Agents (beta). They are `async_mcp_tool()` in Python, `mcpTools()` in TypeScript, and `mcp.NewBetaTools()` in Go. They keep the server's names and descriptions, and most schemas pass through unchanged.

Making a declaration fit the API is the developer's task:

- **Rename** where a name breaks the rules. Names allow letters, digits, underscores, and hyphens, so `book_table` works.
- **Trim** what is too long: names stop at 128 characters, and property names at 64.
- **Inline** schemas that use `$ref`, which is rejected anywhere.